"No fee applies to this request" is the default wording sent to a person making a Data Subject Access Request (DSAR); the alternative charges a fee only where the regime permits one and the request is manifestly unfounded or excessive, and it cites the provision. The same letter promises notice and an explanation before the initial deadline if complexity or simultaneous requests from that person call for extra time, citing the controlling provision where an extension is allowed. Both passages come from the acknowledgment template in the dsar-response skill of Anthropic's claude-for-legal privacy-legal plugin.